**`input_tokens` when the system message is cached**

`input_tokens` in Claude Messages API usage counts only the user message when a `cache_control` breakpoint closes the system message, and this holds on the first request as well as later ones. The system message is reported in one of two other fields:

| Request | `cache_creation_input_tokens` | `cache_read_input_tokens` |
|---|---|---|
| First | entire system message | 0 |
| Later, within the cache lifetime | 0 | entire system message |

The default lifetime of a prompt cache entry is 5 minutes.